**Questions and answers: where a Claude Code worktree session finds its configuration**

A worktree session runs in a git worktree, a second working directory of the same repository. The main checkout is the original directory.

*My `.claude/skills` folder is gitignored. Do my skills load in a worktree?*
Yes, on Claude Code v2.1.277 or later. With no `.claude/skills` directory at the worktree's root, Claude Code falls back to the main checkout's project skills. The same fallback applies to `.claude/agents` and `.claude/commands`.

*What if the worktree has a `.claude/skills` directory?*
Only the worktree's copy loads.

*I installed a plugin at project scope from the main checkout. Is it available?*
In a CLI session it loads in a worktree of that repository when the worktree's `.claude/settings.json` file enables it.

*Where does configuration come from when I start the session in the desktop app?*
Claude Code uses the main checkout's root for project configuration such as settings, hooks, skills, agents, commands and `.mcp.json` servers. Hook commands execute there, and `${CLAUDE_PROJECT_DIR}` names that folder.

*Does a desktop session load anything from the worktree?*
`CLAUDE.md` files and `.claude/rules/` load from it.

*How does a hook in a desktop session reach the files being edited?*
It reads the `cwd` input field, which holds the worktree's path.

*Is the main checkout always the configuration source in the desktop app?*
No. Some sessions read project configuration and run hook commands in the worktree. One example is an SSH session opened on a subfolder of the repository, where `${CLAUDE_PROJECT_DIR}` points at the worktree.